**What archiving a vault leaves behind**

`client.beta.vaults.archive` archives a Claude Managed Agents vault, the resource that holds an end user's credentials for services such as GitHub, Linear or Slack. It does not automatically archive the credentials inside that vault. For a clean sweep, archive the credentials first and the vault afterwards. With the `beta` namespace of the Anthropic Python SDK, an `Anthropic()` client called `client`, and existing `vault` and `credential` objects, the order looks like this:

```python
client.beta.vaults.credentials.archive(credential.id, vault_id=vault.id)
client.beta.vaults.archive(vault.id)
```